Reading cached tokens at $0.50 per million is far cheaper than paying the $5 base input price of Claude Opus 5, but writing to the cache costs more than base input: $6.25 per million tokens for the 5-minute cache and $10 for the 1-hour cache. Prompts shorter than 512 tokens fall below the cacheable minimum. These are the terms of prompt caching for `claude-opus-5`.